**`--repository-folder` in the Claude Code self-hosted runner, version 2.1.329**

`--repository-folder` names the folder that a self-hosted runner's sessions use for a repository. Claude Code 2.1.329 (November 19, 2026) changed it to take most folders in the base folder when the runner uses `--capacity 1`. Above capacity 1, a folder there stops start-up. A session for another repository that overlaps such a folder is refused.